**What the SDK applies in the browser toolset, and what it leaves to you**

Anthropic's Python and TypeScript SDKs apply three of the six safety steps for the beta browser toolset: the URL policy for `navigate`, the confinement of uploads and downloads, and the gating of consequential calls with `confirm`. They do so through the policies and the callable that you pass in. The other three steps fall outside the SDK. Request interception, egress policy on the container, and isolation of the browser host depend on your driver (the code that operates the browser) and on your deployment.